**Three identities in an EFS setup on Google Cloud**

Setting up Enterprise Frontier Safeguards (EFS), the beta feature that stores retained Claude prompts and responses in a platform's own Cloud Storage bucket, involves three identities that are easy to confuse.

*The Anthropic admin.* Calls that register encryption keys and save buckets go to Anthropic's Admin API. A Console Admin API key lacks the ability to save either, so the operator clears `ANTHROPIC_API_KEY` and signs in through the `ant` CLI:

```bash
unset ANTHROPIC_API_KEY
ant auth login --profile admin --admin
export ANTHROPIC_AUTH_TOKEN=$(ant auth print-credentials \
  --profile admin --access-token)
```

The exported token doesn't last long. After a 401 error, rerunning the `export` line supplies a fresh one.

*The EFS key service.* When a platform brings its own Cloud KMS key, a service account has to be allowed to use it. `gcloud kms keys add-iam-policy-binding` grants it both `roles/cloudkms.cryptoKeyEncrypterDecrypter` and `roles/cloudkms.viewer`. For the `us` region the member is `serviceAccount:cmek-service@pinnacle-antfort-ar-us.iam.gserviceaccount.com`. The address carries `ar-eu` or `ar-global` for the other regions, and the grants are repeated for every region that the key serves.

*The Google Cloud user.* Switching off Google's data retention and data sharing for a Claude model is a call to a Google endpoint, authorized with a gcloud token:

```bash
curl "https://HOST/v1beta1/projects/PROJECT_ID/locations/LOCATION/publishers/anthropic/models/MODEL:setPublisherModelConfig" \
  -H "Authorization: Bearer $(gcloud auth print-access-token)" \
  -H "content-type: application/json" \
  -d '{
    "publisherModelConfig": {
      "claudeFeatureConfig": {"advancedAiEnabled": false},
      "dataSharingEnabledProvider": "MODEL_PROVIDER_UNSPECIFIED"
    },
    "updateMask": "claudeFeatureConfig.advancedAiEnabled,dataSharingEnabledProvider"
  }'
```

One request covers both settings for one model. An organization that uses the Cyber Verification Program asks its Anthropic account team before changing either setting.